**Shipping a plugin version today that may be blocked tomorrow**

Say a plugin version's scan is `completed` with `fail`, and you know for certain that scanning is turned off. Work on that version can normally continue, because the scan blocks nothing in that state. The exposure comes later: once anyone enables content scanning, the stored `fail` takes effect from then on. An integration cannot watch for the setting through a field, since none in the Plugins API shows whether content scanning is on.